Priya leads a platform team that spends half of every morning answering the same chat messages: where a runbook lives, which team maintains a table, why a dashboard number dropped. The answers exist, but they are scattered across the wiki, the repositories and the data warehouse, and new hires don't know where to start.

Claude Academy has a use case for this, "Build an 'Ask the Company' agent." It uses Claude Cowork to create an internal agent that gives engineers plain-English answers drawn from the company's wiki, code and warehouse, citing the source of each one. Priya would connect her tools, give Claude a folder of reference files in the Claude desktop app, and paste in a prompt describing the agent. After getting good answers to her test questions, she would turn the work into a shared skill. The use case is listed at 10 minutes.